**Did Anthropic add any kind of endpoint security support for Claude Cowork?**

Yes. On November 2, 2026, Anthropic announced a beta in which Claude Cowork supports endpoint detection and response (EDR) sensors. An EDR sensor is the security agent that detects activity on a machine and reports it to a security team's tools. With the beta, admins can run their organization's EDR sensor inside the virtual machine where Claude Cowork runs code on the user's computer. The announcement lists Desktop as the surface and Team, Enterprise and API as the account types. It was released with beta status on that date.